**Monday morning, and the cloud sign-in has lapsed**

Sofia returns from a week away, opens her infrastructure repository, and Claude Code answers her first request with `Could not load AWS credentials`. She considers reinstalling the tool.

The message means Claude Code couldn't obtain usable credentials on her machine, so the fix is to run the cloud provider's sign-in command and then retry. For AWS:

```bash
aws sso login --profile myprofile
```

For the matching `Could not load Google Cloud credentials` error:

```bash
gcloud auth application-default login
```

Sofia should read the detail after the `·` first, because one case differs. If it says `AWS default-chain credential resolve timed out`, the AWS credential chain hung rather than failed, and the timeout steps apply instead. Those begin with running `aws sts get-caller-identity` in the same shell with the same `AWS_PROFILE` to see whether it hangs too.